# Design note: delivery channels for Connection keys in Claude Desktop on 3P

Unless its entry is labeled otherwise, a managed-configuration key can be set in an MDM profile or the local configuration file, or returned by a bootstrap server. Many keys also work with the Admin Console. Three restrictions shape which channel suits which key.

**Consent.** `inferenceBedrockBaseUrl`, `inferenceBedrockSsoStartUrl`, `inferenceBedrockSsoRegion` and `inferenceBedrockSsoAccountId` wait for the user's approval when they come from a bootstrap server. No approval is needed if machine-scoped device management set that server's address. The `trustBootstrapDelivery` key overrides this default. An MDM profile, the local file and the Enterprise Admin Console never require the approval.

**Origin pinning.** `inferenceBedrockBaseUrl` (**Bedrock base URL**, since 1.2581.0) points the app at a VPC endpoint or a gateway proxy. Its value is `https://`, the host and whatever path the host needs, which for Amazon's Bedrock Mantle hosts is `/anthropic`. Claude Desktop discards a bootstrap-delivered value whose origin differs from that of `bootstrapUrl`. Setting `bootstrapOidc` lifts the limit, and values from an MDM profile, the local file or the Enterprise Admin Console are exempt.

**Admin Console availability.** Two credential keys cannot be set there:

- `inferenceAnthropicApiKey` (**Claude API key**, since 1.8089.0) is the key for the Claude API. Changing **Credential kind** (`inferenceCredentialKind`) switches to browser sign-in or a helper script.
- `inferenceBedrockBearerToken` (**AWS bearer token**, since 1.2581.0) is a static token for inference. Profile or helper-script credentials are the better choice for providers that support them.

A Bedrock proxy URL on a different origin than the bootstrap server thus needs either `bootstrapOidc` or one of the other three channels.